To keep a set of uploaded Agent Skills apart from the rest of a Claude Platform organization, give those custom Skills a dedicated workspace and call them exclusively with keys scoped to it. The reason is that adding people to specific workspaces does not shut them out of one shared location. All service accounts, along with any user whose role in the organization permits API access, can also use the Default Workspace.